The warehouse-inventory agent at a hardware distributor calls Claude, looks up stock levels with a tool, and calls Claude again. To work out where the time goes, an engineer has wrapped every step in hand-written timers that print to a log file, and nobody can match those lines to the order that triggered them.

OpenTelemetry tracing in the Anthropic SDK replaces those timers. The SDK can emit a span, OpenTelemetry's record of a single operation, for each request that it sends to Claude. It can also emit one for each tool use that the SDK's tool runner runs, so the stock lookups are recorded next to the model requests. In the distributor's observability platform, these spans appear nested in the application's own traces, under the order-handling work that caused them. The feature is stable. Setup starts with installing or upgrading to the latest Anthropic SDK.